**Which level set a Claude Tag value?**

A Claude Tag setting can come from several places, and the beta Claude API labels each one. When nothing sets the value and the built-in default is used, the label is `type: "default"`. The organization's Slack defaults, which carry no identifier, appear as `type: "slack_default"`. A workspace of the organization appears as `type: "slack_workspace"` with a `slack_workspace_id` prefixed `slws_`, and the addressed channel as `type: "slack_channel"` with a `slack_channel_id` prefixed `slch_`. These labels are variants of `BetaClaudeTagSettingSource`, used in the `sources` object.